**Q: First week with the Claude Agent SDK here. I want my agent to read files using the MCP filesystem server that starts with `npx`. What do I actually write in code?**

That is a stdio server (a local process), so you give it a `command` and `args`, then allow its tools. The TypeScript options are:

```typescript
options: {
  mcpServers: {
    filesystem: {
      command: "npx",
      args: ["-y", "@modelcontextprotocol/server-filesystem", "/Users/me/projects"]
    }
  },
  allowedTools: ["mcp__filesystem__read_file", "mcp__filesystem__list_directory"]
}
```

Python keeps the same `"command"` and `"args"` keys:

```python
options = ClaudeAgentOptions(
    mcp_servers={
        "filesystem": {
            "command": "npx",
            "args": [
                "-y",
                "@modelcontextprotocol/server-filesystem",
                "/Users/me/projects",
            ],
        }
    },
    allowed_tools=["mcp__filesystem__read_file", "mcp__filesystem__list_directory"],
)
```

Swap `/Users/me/projects` for a directory on your machine, because the server starts only if the path exists. The allow list matters too: MCP tools need explicit permission before Claude can call them.